A sales research assistant moves some conversations from one Claude model to another partway through. Its developer has started writing per-model branches that add or strip the setting controlling what happens to stale reasoning, and the routing code is getting tangled.

That setting is the `block_binding` object inside `thinking`, part of preserved thinking, the Claude API's check that history before a replayed `thinking` block is unchanged. Under the beta header `anthropic-beta: thinking-binding-controls-2026-08-01`, the object is accepted wherever the request's `thinking` type allows it. It can therefore stay in place across a model switch, provided every model in the route accepts it with the type being sent.

```json
"thinking": {"type": "adaptive", "block_binding": {"prefix_mismatch_behavior": "drop_block"}}
```

For a route between models that run the check, such as Claude Fable 5.2 and Claude Sonnet 5.5, the type to send is `adaptive`.